An app installed from a Claude artifact can close, with the programs it launched stopping too, yet remain installed and keep the permissions its user granted. That is the result of a Team or Enterprise admin switching off one of the controls for installing artifacts as apps, a beta feature. Some exceptions to the closing and stopping exist. Re-enabling the control makes the apps and their permissions function again.